**`auto` mode on a terminal resume in Claude Code**

`auto` is a Claude Code permission mode that comes with account requirements. A session that ended in `auto` resumes in `auto` from the terminal only when your account still meets the auto mode requirements. The terminal path means `claude --continue`, `claude --resume <session-id>`, or `claude --resume <name>` when the name matches one session, all run without `-p`.